A TypeScript program that needs to handle a Claude API response event by event consumes it as an async iterable, writing `for await (const event of stream)`. The `stream` value comes from the SDK call `client.messages.stream`, which receives the model, the token limit and the conversation.

```typescript
const stream = client.messages.stream({
  model: "claude-opus-5-6",
  max_tokens: 64000,
  messages: [{ role: "user", content: "Describe a lighthouse" }],
});

for await (const event of stream) {
  console.log(event.type);
}
```